Yesterday Aisha's prototype loaded fine inside Zoom. This morning she restarted her local tunnel, opened the app, and got an empty white area with no error message at all.

The Zoom plugin's zoom-apps-sdk skill (anthropics/knowledge-work-plugins) explains the symptom. A Zoom App shows a blank panel with zero error when its domain is not on the domain allowlist, the list of permitted domains set in the Zoom Marketplace. According to the skill, that list must include the app's own domain, `appssdk.zoom.us`, and any CDN domains the app uses.

Aisha's tunnel is ngrok, and free ngrok URLs change on restart, so Marketplace must be updated each time. The skill names four places to update: Home URL, Redirect URL, OAuth Allow List, and Domain Allow List. It also suggests considering a paid ngrok plan for a stable subdomain.